**Q: If I give the litigation-legal `/claim-chart` skill only my independent claim and say "chart the independents for now," I understand it will go along with that but still tell me what it left out. Is that so?**

A: Yes. In that situation the `/claim-chart` skill in Anthropic's litigation-legal plugin has Claude leave the dependent claims out of the chart while naming the dropped ones explicitly. The notice reads: "Asserted dependents [X, Y, Z] not charted in this run — request: rerun with `--include-dependents` or paste the dependent claim text". Silently skipping dependents is not allowed. The outcome differs if you provide a list of asserted claims that includes dependents, because then the chart must contain rows for each of them.